Reading a missing text project document and deleting one produce slightly different 404 messages in the Claude Compliance API, although both use the `not_found_error` type. A request for the document's content or metadata gets `No project document found with the provided id.` The longer `No project document found with the provided id, or it has already been deleted.` identifies a delete attempt, sent to `DELETE /v1/compliance/apps/projects/documents/{document_id}`.